A star rating blended from Google and Yelp is a wrong number for an owner to quote to a customer, because each site's average describes a separate population. To keep such a figure out of the owner's hands, Claude is instructed not to combine rating averages from different review sites into one total. This rule comes from the review-reputation skill, one of the skills in Anthropic's Small Business plugin.